**Seeing Claude Code metrics once per second while debugging**

Waiting out the default 60000 ms export interval slows down telemetry debugging in Claude Code. A 1-second interval with console output takes three environment variables, exported before `claude` starts. Telemetry is enabled with `CLAUDE_CODE_ENABLE_TELEMETRY=1`, the interval drops to one second with `OTEL_METRIC_EXPORT_INTERVAL=1000`, and the metrics go to the console through `OTEL_METRICS_EXPORTER=console`. Restore the interval before production use.

```bash
export CLAUDE_CODE_ENABLE_TELEMETRY=1
export OTEL_METRIC_EXPORT_INTERVAL=1000
export OTEL_METRICS_EXPORTER=console
```